A mobile developer opens `git diff` after an unattended Claude Code run and faces changes across many files. She had planned the task with Claude beforehand: update the login screen and its two helper files. Scrolling from top to bottom, she loses track of what was supposed to change.

There is a useful order for reading the diff of an unsupervised Claude Code run. She reads the files that were part of the plan first, in her case the login screen and the two helpers. Then she looks for anything outside the plan.

The second pass matters because a run can touch a file she didn't expect, and Claude's summary can read fine without telling her so. Only the diff shows those extra changes.